A junior developer at a design agency is asked to retire an old certificate on an MCP tunnel. Her notes hold two identifiers, one starting with `tnl_` and one starting with `tcrt_`, and she is unsure where each belongs in the request.

Both go in the URL. The Archive Tunnel Certificate endpoint of the Claude API's Tunnels API takes two path parameters, each a string:

- `tunnel_id` is the ID of the tunnel, in the form `tnl_...`.
- `certificate_id` is the ID of the certificate to archive, in the form `tcrt_...`.

They slot into this path:

```
POST /v1/tunnels/{tunnel_id}/certificates/{certificate_id}/archive
```

The `tnl_` value follows `/tunnels/`, and the `tcrt_` value follows `/certificates/`. She also has to send `anthropic-beta: mcp-tunnels-2026-06-22`, as the Tunnels API is in research preview and may change without a deprecation period.